**Q: Do I have to keep a process polling all the time to run self-hosted Claude Managed Agents sessions, or can something trigger them?**

A poller is not the only option. Anthropic's claude-quickstarts repository has five self-hosted sandbox variants that are started by a webhook instead: `cloudflare-containers/`, `cloudflare-worker/`, `daytona/`, `modal/` and `vercel/`. Anthropic sends the `session.status_run_started` webhook. A handler that you deploy verifies it, drains the work queue of the self-hosted environment, and starts one sandbox per claimed session on the provider's compute. Each variant's README is its own runbook, covering how to deploy, register the webhook and test.